Grain, which captures and transcribes meetings, shows two example prompts on its Claude marketplace listing that gather meeting material for later use. The first asks Claude to produce clips: "Find and clip recent moments where customers pushed back on pricing to share with sales." The second asks for a collection of meetings ahead of a QBR, or quarterly business review: "Create a project for AcmeCo with every meeting we've had with them so I can prep for our QBR."